A user may ask Claude to research hotels, compare them, check their ratings, or gather context about what surrounds a hotel, such as attractions and amenities. Those four kinds of query are the ones for which one Claude marketplace listing says its server should be invoked. The server in question is the Tripadvisor plugin, which queries Tripadvisor hotels data.